**`aws:SourceIdentity` in the transcripts policy**

`aws:SourceIdentity` is the condition key that divides the transcripts role's S3 permissions in the Amazon S3 Terraform setup file for Enterprise Frontier Safeguards (EFS). Its value selects what a session can do:

- `anthropic-efs-transcripts`: write objects under `transcripts/*`.
- `anthropic-efs-transcripts-removal`: list versions under `transcripts/*` and delete them permanently.
- `anthropic-efs-transcripts-check`: write, list and remove a probe, confined to `transcripts/test-setup/*`.

None of the three can read objects, because `s3:GetObject` is absent from every statement of the policy.